**Q: Threat modeling our Claude Enterprise MCP tunnel. What's the smallest set of things an attacker has to steal to sit in the middle?**

**A:** Two items from your tunnel stack, the components you run in your cluster or host: the connect token and the private key of a certificate. Someone holding both can run a proxy of their own that Anthropic trusts, and through it they can read your organization's requests. For this reason the compromise response doesn't try to keep the affected tunnel in service. It shuts that tunnel down and replaces it. Plan for the cost in your model as well: archiving the tunnel is permanent, and you add your connectors again afterward with new URLs.